**`/v1/organizations/` and `/v1/user_profiles` on Anthropic-managed Google Cloud**

Paths that start with `/v1/organizations/` are organization-level routes, and `/v1/user_profiles` holds the user profile routes. On Claude Models on Google Cloud (Anthropic managed), the Anthropic-operated Claude API reached through a Google Cloud project, neither group needs a workspace ID. They are exceptions to the platform's general rule, under which the workspace ID, an Anthropic identifier set with `ANTHROPIC_GOOGLE_CLOUD_WORKSPACE_ID`, is a required value unless a base URL is set.